**`error.type` on `anthropic.messages.tool_runner`**

The `error.type` attribute on `anthropic.messages.tool_runner`, the OpenTelemetry span that the Anthropic SDK emits for a Messages tool runner loop, explains why the loop failed. When a request ended the loop, the value is that request's error type. When the runner itself was the part that failed, the value is `client_error`. The attribute is a `string` and applies when the loop failed.